**Runbook review: preparing a Kubernetes rollback of self-hosted Claude Managed Agents**

A draft runbook for redeploying the previous release says: "Reuse the old values files unchanged, scale the servers to zero, and run Helm." It has four gaps.

**The memory limit.** The old chart's limit is 4 GiB, and under it a session that has a thread larger than 512 MiB ends permanently. Set `server.resources.limits.memory` in the old server values file to the limit in use now, which is `6Gi` unless someone changed it.

**Idle cleanup.** This feature deletes the `/workspace` files of idle sessions and has to be off during a rollback. Record any `dispatcher.retentionDays` value from the new sandbox values files. Then set it to `0` wherever a file sets it, in old and new files alike.

**Automated sync.** A tool such as Argo CD can revert edits and restart stopped components. Disable its automated sync before starting. Enable it again only when everything is running and the tool's source matches what was deployed.

**Shutdown order.** The dispatcher, which manages sandboxes, stops first, followed by the sandbox pods. These commands run once per environment, with that environment's namespace in place of `cma`:

```bash
kubectl -n cma scale deployment cma-dispatcher --replicas=0
kubectl -n cma wait --for=delete pod -l anthropic.com/role=dispatcher \
  --field-selector=status.phase=Running --timeout=2m
kubectl -n cma delete pod -l anthropic.com/role=sandbox
```

The servers stop after that. Here `$server` holds the name of the server's Deployment:

```bash
kubectl -n cma-server scale deployment/$server --replicas=0
kubectl -n cma-server wait --for=delete pod -l anthropic.com/role=server --timeout=90s
```

The Helm deployments of the old charts follow once the server pods are gone.